When a message in a RingCentral team chat calls for a rich, interactive and structured presentation, the format to send is an Adaptive Card. Claude can send these cards once it is connected to RingCentral Team Chat through RingCentral Chat, a plugin in the Claude marketplace. Because the connector is still in Beta, its listing notes that features may evolve based on community and user feedback.